An amateur observatory lets Claude steer a telescope mount, and the control loop assumes each response holds a single command. The original code got exactly one call by combining `disable_parallel_tool_use`, which blocks multiple tool calls in a response, with a forcing `tool_choice` of `any` or `tool`.

Models such as Claude Opus 5.6 and Claude Fable 5.1 reject both forcing types with a 400, so the "exactly one" behavior is gone on them. The upper limit survives:

```json
{"type": "auto", "disable_parallel_tool_use": true}
```

This value keeps working on those models and means at most one tool call per response. The mount will not receive two commands from one response, but a response may hold none. The loop needs a branch for that case: the prompt names the expected tool, and the code retries when no call was made.